A marina's berth booking service, written in Go, relays every request for tide and mooring data by hand: it reads the call from Claude, forwards it to a remote MCP server (a service that offers tools over a URL), and copies the answer back. The developer wants Claude to use that server's tools without the relay.

The MCP connector on Claude Platform, a beta feature, fits. In the Anthropic Go SDK, one `client.Beta.Messages.New` request needs two halves. `MCPServers` gives the server's URL and name, and a `BetaMCPToolsetParam` entry in `Tools` names the same server. Neither half is enough alone.

```go
Betas: []anthropic.AnthropicBeta{anthropic.AnthropicBetaMCPClient2025_11_20},
MCPServers: []anthropic.BetaRequestMCPServerURLDefinitionParam{
    {URL: "https://mcp.example.com/mcp", Name: "harbour"},
},
Tools: []anthropic.BetaToolUnionParam{
    {OfMCPToolset: &anthropic.BetaMCPToolsetParam{MCPServerName: "harbour"}},
},
```

These fields belong to `anthropic.BetaMessageNewParams`, beside `Model`, `MaxTokens` and `Messages`.